"We vanished from the AI Overview, so fix our ranking," the owner of a language school tells Priya, her part-time web manager. Priya has a long list of possible tweaks and no idea which one addresses the actual trouble.

The `aio-diagnosis-triage` skill, part of the Automations.app AEO & AI Overview Optimizer plugin, starts one step earlier. It takes a specific AEO or Google AI Overview visibility problem and prioritizes it as one of five kinds of investigation: eligibility, relevance, accuracy, measurement or business outcome. It does this instead of guessing at ranking fixes. Since the skill is meant for a specific problem, Priya narrows the owner's complaint to one case, such as a single course page that no longer seems to appear. The triage then concerns which investigation deserves priority, and edits to the page wait until that is settled.